Samir is a portrait photographer who thinks a lot about where pictures of faces end up. When Claude asks for his driver's license and possibly a live selfie, his first worry is that his face will be fed into an AI model's training.

Identity verification on Claude does not work that way. Anthropic does not use identity data to train its models. The verification data has a narrow purpose: it serves solely to confirm who Samir is and to meet Anthropic's legal and safety obligations.

The amount collected is limited as well. Anthropic asks for the minimum information required to verify an identity and does not gather more than it needs. For an individual like Samir, the things to have ready are a valid physical government-issued photo ID and a phone with a camera.